**Giving only some groups access to Claude Data**

An organization may want its analytics group building dashboards from the company warehouse without offering that to every member. On an Enterprise plan, an owner can restrict Claude Data, Claude's feature for turning data questions into dashboards and other formats, to chosen groups instead of the whole organization. The mechanism for setting that limit is custom roles.